**`GET /v1/messages/batches/{message_batch_id}/results`**

The endpoint `GET /v1/messages/batches/{message_batch_id}/results` is part of the Claude API's beta Message Batches API. It streams the results of a Message Batch as a `.jsonl` file. The batch whose results are wanted is chosen by the `message_batch_id` path segment, and the `/results` suffix distinguishes this call from the one that retrieves the batch itself.

```
GET /v1/messages/batches/{message_batch_id}/results
```